Five engineers and four bankers was the staffing at one investment bank when Anthropic profiled it in a customer case study, so engineers outnumbered bankers. The firm's founder and CEO, Ori Eldarov, said he thought no other investment bank in the world had that balance. The bank is OffDeal, which uses AI across virtually every stage of a deal, from originating new clients to finding buyers, preparing materials and running diligence.